**Credential masking: key names and protected spans**

Credential masking in Claude Code v2.1.234 or later puts `[REDACTED]` in place of recognizable tokens in permission requests relayed to a channel's MCP server. Inside `input_preview`, the tool's arguments, it masks key names as well as values, so a displayed key name may not match the one in the input. It never masks a span that contains shell syntax, path characters, or URL characters. A mask therefore can't hide the command, file path, or destination being approved. Channels are in research preview.